A logistics software vendor ships a C# route-notes feature to customers who reach Claude through different cloud platforms. A developer installed the main Anthropic library, searched it for a cloud-specific client and found only the standard `AnthropicClient`.

The Anthropic C# SDK distributes its platform clients as separate NuGet packages, so each one the vendor needs is installed on its own. Every client has a matching namespace:

| Namespace | Client |
|---|---|
| `Anthropic.Bedrock` | `AnthropicBedrockMantleClient` |
| `Anthropic.Vertex` | `AnthropicVertexClient` |
| `Anthropic.Foundry` | `AnthropicFoundryClient` |
| `Anthropic.Aws` | `AnthropicAwsClient` |

For a customer on Vertex, the developer adds that platform's package, writes `using Anthropic.Vertex;` and works with `AnthropicVertexClient`. The Bedrock client's name includes `Mantle`, and it is a different class in a different namespace from `AnthropicAwsClient`.